**Q: Surely it's good practice to trim the tool list on each request so my shopping agent only sees what's relevant? I'm building with the commerce-builder plugin.**

The commerce-architecture skill of the commerce-builder Claude Code plugin says the opposite: do not vary `tools[]` or the static prompt by request. It points to the commerce-prompt-caching skill for this rule.

The reference agents in anthropics/commerce-agents keep both stable within a deployment. A system that is not wired yet becomes a backend method that fails, and its tool stays registered, so prompt bytes do not change. For a system the business does not have at all, an `enable_*` switch on the role's config is turned off. That removes its tools and prompt lines, and the bytes are then fixed for that deployment.